A podcast editor who codes a little is writing a Windows tool to save what his guests say in Zoom interviews. He wants finished text in the file and no half-formed fragments.

The captions example for the Windows Meeting SDK in the Zoom plugin (anthropics/knowledge-work-plugins) processes only complete live transcription messages and skips partial or streaming ones. Two handlers apply the filter: `onOriginalLanguageMsgReceived`, called for the untranslated message, and `onLiveTranscriptionMsgInfoReceived`, called for the translated transcription message. Each asks the message for its operation type and reads the text only when that type is `SDK_LiveTranscription_OperationType_Complete`. The editor can put his file-writing code inside the same condition.

```cpp
// Only process complete messages (not partial/streaming)
if (messageInfo->GetMessageOperationType() == SDK_LiveTranscription_OperationType_Complete) {
    const zchar_t* content = messageInfo->GetMessageContent();
}
```